Step four of the Claude Console setup for customer-owned storage on Amazon S3 is connecting your bucket and testing the setup. It comes after you have updated your cloud organization's policies, created the bucket and its encryption key, and created the roles for Anthropic. The **Connect storage** dialog is the tool involved: it hands you the setup file and it runs the test. Once that test passes, the bucket can be used in a workspace. The feature belongs to Enterprise Frontier Safeguards, which is in beta.